**"No objection" is not approval**

A user who raises no objection to a modernization plan has not approved it, under the rules of the code-modernization plugin for Claude Code. Approval must be explicit, and until it arrives Claude is instructed to write nothing more after summarizing the plan, using plan mode where the session supports that. This pause is described as the human control point. It closes `/code-modernization:modernize-brief`, the command that produces the Modernization Brief in `MODERNIZATION_BRIEF.md`.